**Q: I'm new to healthcare software. I assumed credentialing and payer enrollment follow published rules that a company like Medallion can just look up and code. Is that how it works?**

Not for much of the work. Anthropic's September 14, 2026 article on healthcare uses of Claude Tag, its Slack teammate product in beta, describes much of Medallion's credentialing, licensing, and payer enrollment work as depending on arcane, undocumented rules. One example is which payers require a minimum number of credentialed providers before a group can enroll. State-specific regulations are another, and there are dozens of similar questions. Medallion's engineers need these answered before they can codify a process into the product.